**Q: I'm building a support page for my Zoom Meeting SDK app. Which error codes point at the meeting itself, like it being full, locked or missing, and what should I tell people?**

The partner-built Zoom plugin's Windows troubleshooting guide (anthropics/knowledge-work-plugins, SDK v6.7.2.26830) lists these among its general network/server errors:

| Code | Meaning | Action |
|---|---|---|
| 4502 | Invalid recurring meeting, no meeting occurrence | Verify meeting recurrence |
| 102006 | Conference does not exist | Verify the meeting number |
| 102004/103001 | Conference already exists | Use a different meeting number |
| 102010/103006 | Attendee limit reached | Contact sales for more attendees |
| 102015/103011 | Conference is locked | Contact the host to unlock |

The last three conditions each have two code numbers, so cover both.